The tunnel client exemption hides the connect token of a Claude Enterprise MCP tunnel from a TLS-intercepting forward proxy, which then sees only the setup component's requests and its setup token. Under this choice, an install that uses a setup token adds the proxy's certificate authority (CA) to `tunnel-gateway` alone, the image that runs the setup component. With your own certificates and no setup token, you build no image and move on to configuring the forward proxy. A running install whose CA was created by the setup component still counts as a setup token install after the token is revoked.